An IT director has rolled out an AI coding tool to her developers, and colleagues in other departments are now asking for access. She wants to know how another company opened such a tool to staff who are not engineers. Pendo, which provides product analytics and AI tools, did this with Claude Code. Its Chief AI Officer, Zain Lakhani, said in Anthropic's customer Q&A with Pendo that all of the company's engineers are on Claude Code, "but it goes well beyond engineering." The mechanism he named was a virtual desktop: Pendo set things up so that everyone can code inside Claude Code through one. Lakhani cited Pendo's finance and people analytics teams as groups outside engineering that use Claude Code for everyday work.